**`stop_details`: the default rule and the beta exception**

`stop_details` follows one rule on ordinary Claude Messages API requests and another under a beta. Ordinarily it holds an object only when `stop_reason` is `refusal`, and that object identifies the policy category that triggered the refusal. With any other stop reason, such as `end_turn` or `max_tokens`, the field is `null`. Once a request enables Resumable Messages, a beta feature, the object is present on every response, with a `type` that repeats the value of `stop_reason`.